Suppose a team saves Claude Haiku 5.5 conversations created under one account and later replays them under another, unlinked account. Part of the saved content won't work there, and the fix is to send each conversation through its originating account. The content in question is the thinking blocks, which Claude Haiku 5.5 limits to the producing account and to accounts linked with it.